`workspace_id` is an optional setting of the Anthropic Terraform provider (beta) on the Claude API. As a rule it does not choose the workspace: the credential does. If the value differs from the credential's workspace, the provider stops. One exception exists from provider 0.2.0, where an API key that isn't scoped to a workspace, and isn't an Admin API key, acts in the workspace named here.